The categorized command structure splits a Claude Code plugin's commands across multiple directories, one for each type of command. In the example from `component-patterns.md`, a reference in the plugin-structure skill, `commands/` holds core commands, `admin-commands/` holds administrative ones and `workflow-commands/` holds workflow automation. The reference recommends it for 15+ commands, clear functional categories or different permission levels. Its stated advantages are organization by purpose, easier maintenance and the ability to restrict access by directory.